When Claude calls a tool that takes minutes, a Python application on the Claude Messages API doesn't have to block until the work ends. It can submit the job to a `ThreadPoolExecutor`, keep the future under the call's ID, and reply at once. A tool that returns quickly still runs on the spot and gets its final result. The immediate reply for the slow case is a `tool_result` with `"status": "running"`, the mechanism behind async tools.

```python
def start_tests(tool_use_id, package):  # executor: ThreadPoolExecutor, running: dict, run_tests: your slow work
    running[tool_use_id] = executor.submit(run_tests, package)
    return {"type": "tool_result", "tool_use_id": tool_use_id,
            "content": f"Started the tests of {package}. They are still running.",
            "status": "running"}
```